A successful rollout of the tunnel stack doesn't show that the install fits your organization's security requirements. For an MCP tunnel in Claude Enterprise, fitting it to those requirements is work that falls to you, the deploying engineer. The Helm chart offers values for cases such as tainted nodes, restricted egress, and a private registry. What the chart deployment steps give you is a reference deployment, which you then adapt.